The `policy-monitor` skill, part of the privacy-legal plugin in Anthropic's claude-for-legal repository, checks whether a team's privacy policy still matches what the team actually does. Its instructions recommend running the sweep weekly, prompted by a recurring reminder that the user sets up in their own scheduler, such as a calendar, a task manager or CI. The command to run is:

```
/privacy-legal:policy-monitor
```

The plugin does not run this on a timer by itself. Scheduled execution requires a scheduled-tasks integration, and that integration is not bundled with the plugin.